A freelance web developer wants Claude Code to keep working on a client's feature in repeated passes, but she needs two controls: a cap on the number of rounds and a way for the work to be declared finished.

The Ralph Loop plugin's `/ralph-loop` command offers both. It starts a loop in the current session, in which the same prompt is fed back until completion:

```bash
/ralph-loop "<prompt>" --max-iterations <n> --completion-promise "<text>"
```

The quoted prompt describes the task. `--max-iterations <n>` stops the loop after N iterations. Its default is unlimited, so leaving it out means there is no cap on the number of rounds. `--completion-promise <text>` sets the phrase that signals completion. The plugin's README recommends always setting an iteration limit, which for this developer means supplying a number every time she runs the command.